A branded pitch deck built from comps, precedents and a leveraged buyout (LBO) analysis is the output of one of Anthropic's Claude Managed Agent templates for investment banking. The request names a target, an acquirer and a thesis in the steering event `Build pitch book: <target> / <acquirer>, thesis: <text>`. Three subagents, called leaf workers, share the job: deck-writer is the only one given `Write`, while researcher and modeler go without it. In the `anthropics/financial-services` repository this template is named `pitch-agent`.